Two 400 errors and one dropped block: that was the outcome on 2026-11-25 when an altered conversation with earlier `thinking` blocks went to Claude Fable 5.2 on the Claude API. One 400 came from `"error"` mode. The other came from sending no mode at all, and including or leaving out the beta header made no difference to it. Only `"drop_block"` led to a `prefix_binding_mismatch` drop in place of a rejection. The field that selects among these modes is `prefix_mismatch_behavior`.